Effort is the setting that controls how much work Claude Fable 5.2 puts into a request. It determines four things: how much the model thinks, how many tool calls it makes, how long a turn takes, and how many tokens it uses. Five levels exist, from lowest to highest: `low`, `medium`, `high`, `xhigh`, and `max`. Tune the level alongside the prompt.